**Q: I've been assuming that self-hosted Claude Managed Agents eventually makes up any scheduled run that fails to start. True?**

Only within limits, and they differ by cause.

**Temporary errors, such as a rate limit:** the server retries every 2 minutes for up to an hour. A schedule that runs more often than hourly gets no retries, so a job set for every 15 minutes isn't retried.

**An outage of every server:** once the outage ends, only the latest missed run starts, and only if it is less than an hour late. Earlier missed runs don't start. A daily run that came due three hours before recovery is skipped too.